# How Claude Desktop reviews shell commands in Manual mode on Claude Platform on AWS

Claude Platform on AWS is the Claude API, operated by Anthropic and billed through an AWS account. When Claude Desktop on 3P uses it as the inference provider, versions 19.39161.1 and later add a check to sessions in the Claude tab that run in **Manual** mode: the session asks the provider to review Claude's shell commands and the sub-agents that Claude starts.

**Scope.** The review takes place even where `autoModeEnabled` is `false`, and no Claude Desktop setting disables it. It includes the runs of a scheduled task and any chat that has advanced file analysis turned on.

**What is sent.** Every request in such a session carries a description of the session, including details such as folder paths and a user name. Because the provider here is Claude Platform on AWS, which Anthropic operates, users' conversations are sent to Anthropic.

**Outcomes.** A command that the review flags is stopped. It doesn't run, and Claude doesn't ask the user about it.

A command can also come back with no verdict. The organization's `builtinToolPolicy` setting then decides what happens:

- By default, the command runs. Claude can still refuse it if the request's content prevented the review, for example because the request was too long.
- With `Bash` set to `"ask"` in `builtinToolPolicy`, Claude asks the user before running it.

The two outcomes are easy to confuse. The `"ask"` value produces a prompt when the review gave no verdict, whereas a flagged command is blocked without a prompt.